Suppose a team works in a Claude Enterprise project for two weeks and only then assigns a cost code. Those two weeks of spend will not count toward the code. If the team later switches to a different code, the earlier usage remains under the old one. For that reason project tags should be added before work starts. Dates from before the organization got access to project tags also shouldn't be read as complete, since reporting by tag begins at that point.